A cache-breaker, in Claude API prompt caching, is something that makes a request diverge from the prefix already cached, and it is the usual suspect when little input is read from the cache. Two situations produce a low read share with no breaker present. In the first, most of the input is unique per-request payload, which can never be cached. In the second, the misses are artifacts of concurrent batch processing. Neither has a fix, so searching the prompt-assembly code will turn up nothing in either case.